Before each release, a language-learning company checks that every lesson page on its staging site has the right title. The tester wants Claude to ask the page for that value directly.

In Claude's browser use tool (`browser_toolset_20260801`), the `javascript_exec` member runs its `text` input as JavaScript in the page context and returns the value of the last expression as text. It is disabled by default and appears only after you enable it:

```json
{
  "type": "browser_toolset_20260801",
  "configs": {
    "javascript_exec": { "enabled": true }
  }
}
```

A call's input can then be `{ "text": "document.title" }`, with an optional `tab_id`. The script runs in your application's browser, not on Anthropic's side. Keep the member disabled unless you need it, since pages can carry text written to manipulate Claude. While it's disabled, Claude may still name it, and your executor answers that call with an error result.